Editors at a local-events website keep redoing listings that their Claude Haiku 4.5 agent, running on Claude Managed Agents, gets wrong. The developer assumes that fewer failures will mean paying for a bigger model family.

Claude Haiku 5.5 is the model to try first, as it suits high-volume work with checkable outputs. On Anthropic's Claude Managed Agents task set, Claude Haiku 4.5 as served passed 62% of attempts at $0.041 USD in token cost per attempt. Claude Haiku 5.5 at `medium` effort passed 93% at about $0.010 USD per attempt. That works out to about 84% less per passed attempt.

Those figures come from one run per model, so they justify a trial and aren't a forecast. The developer works through the migration guide for Claude Haiku 5.5, since changing only the model ID can cause errors, then compares pass rate and cost per completed listing on the site's own data.